An administrator in a Claude Enterprise organization who knows a plugin marketplace's ID and wants its record sends that ID to one Claude API route:

```
GET /v1/organizations/plugin_marketplaces/{marketplace_id}
```

What comes back is a `PluginMarketplace` object describing that one marketplace. This operation is named Get Plugin Marketplace. It is one of the Plugins API endpoints, which serve Claude Enterprise organizations only and are unavailable where HIPAA readiness is enabled or on Claude Platform (Claude Console).